# Worked example: the baseline run of an insurance claims agent

The Claude Cookbook guide "Cost Optimization on the Claude API," published August 9, 2026, measured an auto claims agent built on the Claude Messages API before changing anything about it.

**Model and settings.** The guide recommends starting on Opus or Fable, holding a high intelligence ceiling and trying other cost levers before trading away reasoning ability. Its baseline was deliberately unoptimized: Opus at effort=high with a full tool loop, without prompt caching or context management.

**Test set.** The eval was small on purpose, since a few representative tasks with known-good answers suffice to catch regressions. It used ten claims, CLM-001 through CLM-010, with human-labeled verdicts.

**One claim through the loop.** The agent received a claim as a user message. After each response, the Python harness appended the response's `content` to `messages` under the assistant role and gathered blocks where `type == "tool_use"`, such as calls to `get_claim` or `get_policy`. It ran those tools and replied with a single user message containing one block per call, where `tu` is a `tool_use` block:

```python
{
    "type": "tool_result",
    "tool_use_id": tu.id,
    "content": execute_tool(tu.name, tu.input),
}
```

Here `execute_tool` is the harness's own function for running a tool. The loop ended when a terminal decision tool such as `approve_claim` or `refer_to_siu` was called, when a response called no tools, or at `max_turns`, 6 by default.

**Result.** The published run scored 10/10 correct in 36 turns, at $0.2906 per task and $2.9063 in total. That became the reference point for later cost reductions. Outputs are nondeterministic, so a rerun may return different figures.